Anthropic-managed service accounts, whose IDs look like `svac_...`, exist one per workspace: Anthropic creates one in every workspace where Claude Managed Agents (beta) sessions run. Such an account stays separate from the service accounts you set up yourself. It is absent from the list of those accounts, and the service account endpoints of the Admin API don't return it.